**Q: Once the vectors are in MongoDB, the chatbot can search them automatically, can't it? I'm on the Claude Cookbook's Claude and MongoDB RAG tutorial.**

Stored vectors alone are not enough. The March 2024 tutorial requires a MongoDB Atlas vector search index so that queries typed into the chatbot can be searched against the records in the `hacker_noon_tech_news` collection. Create it in the Atlas JSON editor, name it `vector_index`, and use this definition:

```json
{
  "fields": [{
    "numDimensions": 1536,
    "path": "embedding",
    "similarity": "cosine",
    "type": "vector"
  }]
}
```

The definition indexes the `embedding` field as a vector of 1536 dimensions and compares vectors by cosine similarity.